After a crash, a restarted eval of a Claude app should run only the work that is missing from its results. The risk to avoid is a duplicate-rep row, where the recorded score and the recorded transcript originate in different calls. A runner prevents this by making resume idempotent on the pair of test case and repetition number, written as the `(case, rep)` key.